Runners using a marathon-training coach sometimes report an injury, get a revised plan from `claude-opus-5-5`, and then admit they tapped the wrong option. The developer wants an undo that removes those last exchanges, but a forked copy still contained them.

That result is expected with message threads, the beta feature that stores a conversation on the server between Messages API turns. A fork always copies the whole conversation. Rolling back goes through the SDK helper's params, which hold the helper's fields and the full conversation:

1. Read `thread.params` (C#, Go: `thread.Params`; Java: `thread.params()`; PHP: `$thread->params()`).
2. Cut `messages` back so that the unwanted later turns are gone.
3. Pass the params to the method that creates a helper, which starts a new thread.

Except in Ruby, the params omit the request options, so supply them again in step 3.